Reaching a first answer from the Windsor.ai for Web Analytics plugin for Claude involves signing in to the Windsor.ai web analytics MCP (Model Context Protocol) server and connecting, or reconnecting, data sources like Google Search Console and Google Analytics 4. That setup work falls to the `web-analytics-get-started` skill. Reporting, ranking, comparing and trending site and search performance over several sources is handled by a different skill, `web-analytics-insights`.